Freezing a separate prompt and tool list for every model in a shared Claude conversation is the right start for preserved thinking, yet failures remain. When one model reads thinking that another produced, it checks those blocks against a prefix that differs from the one they were produced under. The repair depends on the thinking mode. If `adaptive` thinking is not in use, consolidate on a single `system` and `tools`, and delete all earlier thinking one time. If it is, send `"drop_block"` as the `prefix_mismatch_behavior` on the checking model's requests.